**Q: Does defining tools inline work for MCP connector servers too, and on which platforms? Where do the connection settings go?**

It does, with a second beta. Send `mcp-client-2026-09-15` together with `inline-tools-2026-09-15`. The `definition` inside the `tool_addition` block of your appended `role: "system"` message can then be an `mcp_toolset`. The server's connection details do not move into the message; they stay in `mcp_servers`.

The `mcp-client-2026-09-15` beta is available on the Claude API and on Claude Models on Google Cloud (Anthropic managed). It includes the older `mcp-client-2025-11-20`, so send the new header in place of the old one. Expect one change in responses: when the API fetched a server's tool list, the response begins with an `mcp_tool_listing` block for each server fetched.